**Quickstart: preparing a Rust project for EFS customer-owned storage**

Four steps get a Rust program ready to call the Claude Admin API for customer-owned storage, the Enterprise Frontier Safeguards (EFS, in beta) feature that keeps a workspace's Sealed Safety Data in a bucket in your own cloud account.

**1. Switch on the Admin API methods.** In the Anthropic Rust SDK, they are turned on by the `admin` feature:

```bash
cargo add anthropic --features admin
```

**2. Provide the right credential.** These requests take an access token with the `org:admin` scope, and the account behind the token must have the admin role. Make the token the only Anthropic credential of the two in the environment:

```bash
export ANTHROPIC_AUTH_TOKEN="<your access token>"
unset ANTHROPIC_API_KEY
```

The `unset` line is needed. If `ANTHROPIC_API_KEY` and `ANTHROPIC_AUTH_TOKEN` both hold values, the SDK sends the API key.

**3. Skip the header code.** The Rust SDK, like the Go, Java, PHP and Ruby SDKs, sends your credential and the `anthropic-version` header on your behalf, so the program has no reason to build either one.

**4. Read refusals with the Rust method.** When the API refuses a request, the response body carries a code at `error.details.error_code`. Developers who come from Go, Java, PHP or Ruby may expect to find it in the error's text, because those SDKs place the complete body there. The text of a Rust error doesn't include the body. Call `error_code()` on the API error to get the code.